A partnerships officer needs answers from a very large database, but neither she nor her teammates are programmers, and the engineering queue is long. She assumes the only option is to wait.

One of Prosper Global's teams in Kenya took another route. In Anthropic's "Claude for Nonprofits" Q&A, Nayid Orozco was asked for examples of work that was not realistic before the humanitarian organization's Claude deployment. Orozco, its AI Solutions and Delivery Manager, pointed to the JobTech Alliance team. Its members do not come from a software engineering background, yet they built their own MCP server, the piece of software they used to query a million-row SQL database.

Orozco called this "the kind of technical capability that used to require dedicated engineering support." For the officer, the example shows a non-engineering team building its own access to data of that size.